The `nav-tieout` skill belongs to the statement-auditor agent plugin in Anthropic's GitHub repository anthropics/financial-services, at `plugins/agent-plugins/statement-auditor/skills/nav-tieout/SKILL.md`. Its job is to tie a limited partner (LP) statement to the fund's net asset value (NAV) pack. It does so by recomputing the LP's capital account from the NAV components and flagging any line that doesn't agree. The skill's description gives its timing in one sentence: "Use before LP statements are distributed."